Halfway through preparing a quarterly forecast, Dmitri in finance hits a spending limit in Claude. He needs more capacity to finish and does not know whom to contact or where to send the request.

His group uses a Claude pooled budget, an Enterprise feature that gives a group one shared monthly amount while members keep their own limits. Under pooled budgets, anyone who hits a limit can ask for more from inside Claude, and that request goes to admins. Dmitri can therefore make the request in Claude itself. The option is open to anyone who hits a limit, and a member can be stopped either because their own limit has run out or because every pooled budget they can use is used up.